After a couple of rounds, a legal-templates founder finally sees her agent pass on the example it has been tuned against. She wants to know whether it also handles her other examples, without sitting idle while each one runs.

Anthropic's launch-your-agent skill for Claude Code holds back every eval case except case 1 until this point. Once an agent version passes, Claude fires the held-back cases against that winning version using `run-evals.sh`. They run as parallel background tasks, so the conversation continues in the meantime.

The script lives in `evals/` and loops over the cases. It creates one Claude Managed Agents session per case, sends the kickoff, and collects the `outcome_evaluations[]` verdicts and usage into `evals/results-<agent-version>.json`. A version that hasn't passed yet stays in the iterate loop, and the held-back cases wait.